**The import a Python MCP prompt needs for its message types**

A prompt function in a Python Model Context Protocol (MCP) server returns messages for Claude, so its code names message types: `list[base.Message]` as the return annotation and `base.UserMessage(prompt)` for a user message. These names depend on an import to remember when defining prompts. They come from the `base` module in `mcp.server.fastmcp.prompts`.

```python
from mcp.server.fastmcp.prompts import base
```